**`version_id` in Download Code Artifact Version Content**

`version_id` is the second path parameter of the Compliance API endpoint Download Code Artifact Version Content, `GET /v1/compliance/apps/code/artifacts/{artifact_id}/versions/{version_id}`. It is a string and an opaque version identifier, and its value comes from the Artifact's `versions` list. Older versions are dropped as new ones are published, so a `version_id` that worked earlier can later return `404`. Listing the Artifact's versions again shows which identifiers are still kept.